**Q: We blocked `*.claude.ai`, and Claude Desktop on Claude for Government worked fine until we pushed an app update. Now Cowork won't start. Why?**

Your wildcard also blocks `downloads.claude.ai`. On devices installed with the standard installer, Chat conversations, Cowork tasks, and Code sessions can't start unless the app has already downloaded the components they need from that host. That explains why devices that already had them kept working.

App updates often change those components. When that happens, the sandbox virtual machine, which runs shell commands in Cowork and Advanced file analysis in Chat, cannot start until the app downloads the new versions from `downloads.claude.ai`. Devices installed with the offline installer variant include the components and are not affected by the block.